**Is the StubHub ticket info in Claude just a stored snapshot? I assumed the prices would be out of date.**

Not according to StubHub's listing on the Claude marketplace. The listing says that StubHub in Claude provides access to live ticket availability, pricing and view quality in real time, so those three kinds of information are described as current and not as a stored copy. The same listing adds that this access comes with an assistant that remembers your preferences. Both points are claims made on the listing page at claude.com/marketplace/plugins/stubhub.